**Using `mock.clock` to test a `/countdown 3` timer**

`mock.clock(on)` lets this TypeScript test check three seconds of a Claude Code mod's behavior without waiting. The mod's `/countdown` hook runs a one-second timer and shows the toast `Time is up` at zero. A `ui.toast` stub collects toast text; the first `expect` proves nothing appears early, and the second proves the toast appears once.

```typescript
import { expect, mock, test } from 'claude-code/testing'

test('the countdown ends with a toast', async ($, on) => {
  const clock = mock.clock(on)
  const toasts: string[] = []
  on('ui.toast', ($, e) => {
    toasts.push(e.text)
    return { value: undefined }
  })

  await $.command.run({ command: 'countdown', args: '3' })
  await clock.advance(2000)
  expect(toasts).toEqual([])
  await clock.advance(1000)
  expect(toasts).toEqual(['Time is up'])
})
```